**Automating software that has no programmatic interface**

Some applications can only be operated by looking at a screen and clicking. Python and TypeScript developers can hand that work to Claude: the SDK runs the checks they configure, forwards each call that passes to their driver, and builds the `tool_result` from what comes back. Requests go through the Messages API. The feature carries beta status and works on select models rather than all of them, and the model list varies by platform. Its name is the browser and computer use SDK toolsets.